Replacing a stored credential on Claude Models on Google Cloud (Anthropic managed) might involve creating a new one with `POST /v1/vaults/{vault_id}/credentials` and deleting the old one with `DELETE /v1/vaults/{vault_id}/credentials/{credential_id}`. It might instead mean changing the existing one with `POST /v1/vaults/{vault_id}/credentials/{credential_id}`. Whichever path is taken, Google Cloud IAM checks `vaults.update`. Holding `vaults.create` or `vaults.delete` does not help, as they are limited to `POST /v1/vaults` and `DELETE /v1/vaults/{vault_id}` respectively.